**Where to earn a credential in Claude**

After a year of using Claude, Anthropic's AI model, in her daily work, a freelance data analyst named Hana wants something formal to show prospective clients. She wonders whether a credential exists and where she would go to earn one.

Anthropic's Claude partners page, at claude.com/partners, has an entry titled "Get Claude certified." It sends anyone with Hana's goal to Anthropic Academy, with the instruction: "Check out Anthropic Academy to get Claude certified."

So Hana should head to Anthropic Academy. The same page lists other entries that serve different needs: an application to the Claude Partner Network, Anthropic's program for building an enterprise AI practice, and a Partner Portal login for those already working with Anthropic. For certification, Anthropic Academy is the destination the page names.